Step 2.5, titled "Supplement vs. replace", is a conditional step in the study-plan skill (`/law-student:study-plan`) of the Law Student plugin in Anthropic's claude-for-legal GitHub repository. It runs when the `Prep course` field in the student's profile names a structured commercial prep course. The profile is read from this file:

```
~/.claude/plugins/config/claude-for-legal/law-student/CLAUDE.md
```

If the field holds `self` or `N/A`, the step is skipped, since there is no course to supplement.